The office manager of a small architecture firm remembers reading in September 2025 that Claude's ability to produce spreadsheets, slide decks, documents and PDFs was only a preview. Before she builds the firm's monthly reporting around it, she wants to know whether that is still true.

It is no longer a preview. Anthropic added an update dated October 21, 2025 to its announcement of Claude's file creation feature, stating that the feature was "generally available for paid plans with network and egress controls." At the September 9, 2025 launch, the preview had covered Max, Team and Enterprise users, with Pro users to follow. As of the October update, availability extended to paid plans generally, and the release included network and egress controls. If her firm pays for a Claude plan, the general availability statement covers it.